Worried that Claude's API would receive a block with no label, the author of a Go legal-clause drafting tool hunts for a replacement constant after the old one disappears in an upgrade.

None is needed in a request. Go SDK v2 (Claude API version `2026-10-21`) makes required one-value fields constants, and such a field marshals as its one value when it is left out. Delete it from the beta struct literal:

```go
// Before
anthropic.BetaManagedAgentsTextBlockParam{
	Type: anthropic.BetaManagedAgentsTextBlockTypeText,
	Text: "Hello Claude!",
}

// After
anthropic.BetaManagedAgentsTextBlockParam{
	Text: "Hello Claude!",
}
```

When reading a response, compare the field with the string:

```go
switch event.Type {
case "agent.message":
}
```

This applies to required fields. Optional ones keep their enum.